**Time limit on a hold: how it's computed and what it covers**

The time limit for holding one wait call (leaving Claude's `wait` call unanswered) is the smaller of Claude's `timeout_seconds` input and the wait tool's `max_wait_seconds`. If neither is set, no limit exists, so consider one of your own. A wait that outlasts the cache's lifetime loses the cache. The limit covers a single wait, and Claude can call `wait` again, so giving up on an async call that never finishes means ending that call. These rules are part of async tools on the Claude API, for models that support them.